**Sampling parameters and assistant prefills on Claude Sonnet 5.6**

Sampling parameters, such as `temperature`, return errors on Claude Sonnet 5.6, and so do assistant prefills, where the request supplies the start of the assistant's reply. In a Messages API migration, removing sampling parameters is a step for code from Claude Sonnet 4.6, Sonnet 4.5, Sonnet 4, or Haiku 4.5. Replacing prefills is a step for a shorter list: Claude Sonnet 4.5, Sonnet 4, or Haiku 4.5.